Two kinds of data come first in a discounted cash flow (DCF) build: market data and historical financials. Stock prices, beta and similar metrics come from configured MCP servers or from web search/fetch, with the user asked for anything specific still needed. Historical figures come from MCP servers like Daloopa, then from the user if MCP lacks them, and last from manual extraction of 10-Ks on SEC EDGAR. Claude receives these instructions from the dcf-model skill in Anthropic's anthropics/financial-services GitHub repository.